Send is a plugin listed in the Claude marketplace on claude.com. Its job is to take any HTML that a user creates in Claude and publish it as a sharable link, so the page can be passed to other people. The listing sums up this division of work in its tagline: "Create HTML in Claude. Share it with Send."